**How `thinking_tokens` relates to `output_tokens`**

In the `usage` object of a Claude Messages API response, `thinking_tokens` (found under `output_tokens_details`) counts internal reasoning, and it is always less than or equal to `output_tokens`. The reason is that `output_tokens` is the inclusive total used for billing, and reasoning tokens are one part of it. Subtracting one from the other, `output_tokens - thinking_tokens`, approximates the output that was not reasoning. With `output_tokens` at 900 and `thinking_tokens` at 600, for instance, about 300 tokens were non-reasoning output.